Picture an agent whose tools can send email or edit files, and whose long history needs condensing. Will asking Claude for a summary fire one of those tools? It won't. The definitions in the request are read during summarization, and not one of them is run, so the agent can keep its usual tool list on the call. This holds for on-demand compaction, the Claude API beta requested through `"compaction": {"type": "summarize"}` with the `compact-2026-09-04` header.